**`zoom-general` as classifier and chaining layer**

`zoom-general`, a skill in the partner-built Zoom plugin of Anthropic's knowledge-work-plugins repository, serves as the classifier and chaining layer for complex developer queries. It lays out four steps:

1. Detect product signals in the query.
2. Pick one primary skill.
3. Attach secondary skills for auth, events or deployment edges.
4. Ask one short clarifier, and only when two routes match with similar confidence.

The result is a chain of skills led by a single primary one.